**What does resending actually do after a failed thread summary?**

*Hi! My Claude API message thread hit the threshold compaction (beta) trigger and the `compaction` block came back with `content: null`. If I resend, is there any real chance of a different result?*

There is, because an identical request makes the API run another summary call. For a continue request, leave `previous_message_id` unchanged.

Success isn't guaranteed. The second call might fail too, for example when the request includes `tools`. When `stop_reason` was `"refusal"`, meaning safeguards blocked the summary, the same request might be refused again. After a refusal, choose one of the other routes: write your own summary, provided no async tool call is running, or send the full conversation without `thread`.